Swap or keep everything? Each summary response that returns while a Claude API conversation has been running forces this choice. A usable summary replaces precisely the messages that were sent, with the turns added since then following it. A response without a summary is a failed request, so nothing is removed and the history stays whole. In background compaction (beta), the application tells the two cases apart by whether `stop_reason` equals `"compaction"`.